**About $1.50 on Claude Opus 5, about $1.00 on Claude Sonnet 5**

Roughly $1.50 with Claude Opus 5 and roughly $1.00 with Claude Sonnet 5 was the price of one busy-day briefing run covering two Slack channels and two GitHub repositories, which together held around 140 messages and 25 pull requests. When none of the sources could be read, a run came to between $0.15 and $0.30. These are the authors' own test figures for daily-brief, Anthropic's Claude Managed Agents quickstart. They predate the change of default model to Claude Sonnet 5.5, and users are advised to check the per-run cost printed by `scripts/run.sh`.